**Worked example: average salary by department**

This example traces one question through the Retrieval Augmented Generation (RAG) pipeline in the Claude Cookbook's Text to SQL guide (Python, published September 23, 2024, with `MODEL_NAME = "claude-sonnet-5-5"`). RAG here means looking up the schema columns that best match a question and showing Claude those. The SQLite test database has two tables, `employees` and `departments`.

**Question.** "What is the average salary of employees in each department?"

**Retrieval.** Calling `vectordb.search` on the guide's store of column embeddings ranked `employees.salary` first and `employees.department_id` second, both near 0.73, followed by `departments.name` near 0.68. Each hit arrives as a `similarity` number plus the column's `metadata`.

**Prompt.** `generate_prompt_with_rag(query)` runs `vectordb.search(query, k=10, similarity_threshold=0.3)` and formats the hits as lines such as `Table: employees, Column: salary, Type: REAL`. The test database has only nine columns, and all nine appeared. Those lines go to `generate_prompt_with_cot(schema_info, query)` as a substitute for the full schema. The finished prompt has the columns inside `<schema>`, two solved examples inside `<examples>` and the question inside `<query>`, and it asks for reasoning in `<thought_process>` tags followed by the query in `<sql>` tags.

**Generation and execution.** `generate_sql` is the guide's helper that gets Claude's response, and `run_sql` executes SQL against the database.

```python
prompt = generate_prompt_with_rag(user_query)
result = generate_sql(prompt)
sql = result.split("<sql>")[1].split("</sql>")[0].strip()
query_result = run_sql(sql)
```

The response contains reasoning as well as SQL, so the third line keeps only the text between the opening and closing `<sql>` tags and trims whitespace. The query recorded in the guide was:

```sql
SELECT d.name, AVG(e.salary) as average_salary
FROM employees e
JOIN departments d ON e.department_id = d.id
GROUP BY d.name;
```

It returned ten rows, one for each department.